**Fast first tool call or fewer sandboxes: can I pick on self-hosted Claude Managed Agents, and what do I give up either way?**

You can, with `scheduler.sandbox_claim` (`CMA_SCHEDULER__SANDBOX_CLAIM`), which decides when a worker can start a session's sandbox.

- `immediate`, the default, lets the worker start it as soon as the session is created. The first tool call waits the least, but a sandbox can start for a session that never needs one.
- `tool_call` lets it start at the session's first tool call that needs the sandbox. A session that makes no such call uses no sandbox, but you lose the head start on the first call.

Keep `immediate` when first-call latency matters most. Choose `tool_call` when many sessions end without calling anything that needs a sandbox.